Surveyors sometimes abort a map build in a drone mapping service, and its developer needs one handler that leaves the stored history correct whichever moment they choose.

The build is an async tool call on the Claude API, ended early with a `failed` result. Its position depends on `messages`. If a response from Claude follows the call's last result, the handler adds the `failed` result. If none follows, the `failed` result replaces that last result and doesn't become a second one. When the replaced block is a progress update (a later `running` result with partial output, such as tiles stitched so far), its output is copied into the new result or it's lost.

The handler also checks the last response for a `tool_use` block without a result and answers it in the same message. A held call to the `wait` tool gets `A result arrived.`